**Defaulting to 1M context in Claude Desktop**

An administrator who wants Claude Desktop to default to 1M context has had a true-or-false managed setting for it since release v1.28929.0 (2026-08-11). In a JSON configuration, whether from a local file or a bootstrap server, the field is `prefer1mContext` inside the `models` object. When deployed through MDM as a plist or registry value, the same setting is named `modelPrefer1mContext`.

```json
{
  "models": {
    "prefer1mContext": true
  }
}
```